To place `secretProperty` inside the metadata of a Messages request, and not at the top level of the body, work on the nested builder. In the Anthropic Java SDK for the Claude API, that builder belongs to `com.anthropic.models.messages.Metadata`. Supply only trusted data, and read the property back later from the built nested object with `_additionalProperties()`. The method that adds it is `putAdditionalProperty()`:

```java
MessageCreateParams params = MessageCreateParams.builder()
    .maxTokens(1024L)
    .addUserMessage("Hello, Claude")
    .model(Model.CLAUDE_OPUS_5_6)
    .metadata(
        Metadata.builder()
            .putAdditionalProperty("secretProperty", JsonValue.from("42"))
            .build()
    )
    .build();
```